**Is matching on the message text fine for Compliance API errors?**

*Our Claude Compliance API client compares error message strings exactly. They haven't changed on us, so I assume they're guaranteed.*

They aren't guaranteed. The parts covered by the API contract are the HTTP status code and the `error.type` value in the JSON body, such as `invalid_request_error` or `permission_error`, so branch on those two. Message wording might be revised over time, which would break an exact comparison.

Messages are still stable enough to paste into a runbook for the people on call. Your code needs more than status and type only for a few responses that share both: there it should read `error.details.error_code` if the response has one, and use the message if not.